`client.organization.users.remove` is how the Anthropic Python SDK removes a member from a Claude Enterprise organization through the Claude Admin API. It takes the member's ID, needs a key with `write:members`, and does not work for members with administrative roles or where an identity provider manages membership over SCIM.

```python
import anthropic

client = anthropic.Anthropic()

removed_user = client.organization.users.remove("user_01AbCdEfGhIjKlMnOpQrSt")

print(f"id: {removed_user.id}")
```

The response has two fields, a `type` of `user_deleted` and the removed member's `id`:

```json
{"type": "user_deleted", "id": "user_01AbCdEfGhIjKlMnOpQrSt"}
```